**The new entry exists, but nothing is connected yet**

Leila, a systems administrator at a software consultancy, has added an entry named "Microsoft Entra" to her Claude parent organization. She now wants it tied to the actual sign-in app and wants users and groups to sync.

That entry is an identity provider in Claude centralized management, and it needs two connections. First, she opens it, selects "Configure SSO", and connects her SAML or OIDC application in the setup portal. This sets up single sign-on (SSO). Second, because she uses directory sync, she selects "Set up directory sync" and connects SCIM in the setup portal. SCIM syncs the identity provider's users and groups, known as its directory. An organization that doesn't use directory sync skips that second step.

Connecting multiple identity providers is a beta feature for parent organizations enrolled in centralized management, on Enterprise plans and Claude Platform.